Before a workspace can store Sealed Safety Data in your own Amazon S3 bucket through Enterprise Frontier Safeguards (beta), the bucket must pass activation, and the attach request must identify it correctly. A mistyped ID is one way to fail, because `external_storage_id` has to name an External Storage record (Anthropic's record of the bucket) in your organization. Both problems are fixable on your side: activate the bucket or correct the ID and repeat the request. Contact your Anthropic account team if the `message` states a different reason. The Claude Admin API labels these failures `storage_not_attachable`.